**Q: I've never written a test in my life. What does "writing an eval" in skill-creator actually involve?**

In skill-creator, Anthropic's tool for authors of Agent Skills, evals are tests that check Claude does what you expect for a given prompt. Your part has two steps. You define some test prompts, adding files if the task needs them, and you describe what good looks like. Skill-creator then tells you whether the skill holds up. Anthropic, which announced this capability on March 3, 2026, noted that the process will feel familiar to anyone who has written software tests, though it does not require writing code.